Nimble is a plugin in the Claude marketplace, where its listing calls it a web data toolkit. Once installed, it gives Claude the ability to fetch, search, scrape and crawl the live web. The plugin also lets Claude work with structured data agents, which are extractors that pull structured data from websites. The listing's summary line reads "search, extract, map, crawl the web and work with structured data agents."